**Monitoring by status code overlooks schema mismatches**

An alert that fires on non-200 responses stays quiet when Claude API structured output fails to match its schema, because the call returns 200. Looking at `stop_details` adds nothing: it is `null`, seen as `nil` by Ruby, `None` by Python and `Optional.empty()` by Java. The evidence sits in `stop_reason`, or in the `message_delta` event when streaming, with the value `schema_enforcement_failed` on models later than Claude 5.5. Amazon Bedrock, message threads, batch results and OpenAI SDK compatibility change what you receive and need their own handling.